A wedding-planning chat product sends tiny background calls while couples deliberate, so the stored conversation stays warm. The code fires them off and ignores any errors.

Ignoring errors is the weak point. These calls are keep-alive requests, which refresh the Claude API's 5-minute prompt cache (the stored prompt prefix that later requests read cheaply). If one times out, the cache expires and the next turn must write the prefix again.

Anthropic hit this on Claude Sonnet 5.5 in September 2026, in a run with a 6-minute pause before every turn. Two of 39 keep-alive requests timed out. The session wrote 214,000 tokens to the cache, against 80,000 to 85,000 in the other two runs, and cost 38% more than that run's 1-hour session. Log failed keep-alives and watch cache writes in each response's `usage` fields, or choose the 1-hour duration, which needs no keep-alive requests.